**Claude ran `cat` on a path that doesn't exist and I never saw `file_not_found`. I thought that was the code for any missing file?**

That code is narrower than you expected. In the Claude API's code execution tool, `file_not_found` belongs only to the text editor sub-tool, `text_editor_code_execution`, and appears when a view or edit targets a file that doesn't exist. A failing shell command such as your `cat` is reported through a non-zero `return_code` and a message in `stderr`.

The bash sub-tool, `bash_code_execution`, has one code of its own: `output_file_too_large`, returned when a command's output exceeds the maximum size. By contrast, `invalid_tool_input` is shared. Either sub-tool can return it when the parameters provided to the tool are invalid.